Mariam runs a six-person design studio and does most of her own proposal writing with Claude. She hits her limits often and wonders whether she should buy the biggest subscription she can find and put her whole staff on it.

The Claude Ultra plan is a paid plan for individual consumers. It suits Mariam if she wants more capacity for herself, since it includes 10 times the Pro plan's usage every week. It isn't the plan aimed at a group of colleagues. Organizations that want to use Claude with a team should look at the Team and Enterprise plans instead.

Her decision splits in two. For her own personal subscription, Ultra is an option. For bringing her five employees onto Claude as a studio, she compares Team and Enterprise.